The owner of a family restaurant uses Claude on the Free plan to plan menus. His nephew, who works at a large company, uses Claude through an Enterprise plan. Over dinner they wonder whether speaking to the assistant in their home language, rather than English, is reserved for one of them.

It is open to both. According to Anthropic's Claude changelog entry of December 17, 2026, voice mode (talking with Claude) and dictation (speaking prompts aloud) in languages other than English were in beta on all plans. The entry names those plans as including Free, Pro, Max, Ultra, Team, and Enterprise. The restaurant owner's Free plan and the nephew's Enterprise plan both appear on that list. The condition to keep in mind is the beta status: as of that date, Anthropic described non-English voice mode and dictation as a beta on every one of those plans.